The AgentMail plugin in the Claude marketplace, which gives an agent its own email address, is made up of six components. They are `agent-email-patterns`, `agentid`, `agentmail`, `agentmail-cli`, `agentmail-mcp` and `agentmail-toolkit`. In that order, they deal with architecture patterns, third-party accounts, the TypeScript or Python SDK, the official CLI, the hosted MCP server, and tools for agent frameworks.